An operations analyst wants to see which colleagues drive Claude costs in Slack. Her join against claude.ai accounts matches nothing, and the per-person rows add up to less than the Slack total.

Both symptoms are expected in the legacy Claude Enterprise cost report, `GET /v1/organizations/analytics/cost_report` (Claude Enterprise plan, `read:analytics` scope). The `claude_tag_user_id` field, populated only with `group_by[]=claude_tag_user_id`, is a Slack user ID such as `U0123ABCDEF` and not a claude.ai user ID. It is null for usage outside Claude Tag (Claude in Slack), and also for Claude Tag usage not attributed to a single user, such as `monitoring` and `proactive` usage that Claude initiated. Per-user rows can therefore sum to less than the Claude Tag total.

She cannot combine it with `group_by[]=rbac_group_id` or the `rbac_group_ids[]` filter. New integrations should use `GET /v1/organizations/analytics/cost`.